Returning a multiagent setting to its default, nested keys included, takes a single value in Claude Managed Agents (beta). During an `agents.update()` that merges into an existing `multiagent_20261001` block, that value restores the default of the key it is assigned to and of all keys beneath it. It is a reset and never an off switch. Applied to `workflows`, the member that lets an agent start workflow runs, it yields the enabled state, because enabled is the default. The value is `null`.